**Recognizing an API key object in an Admin API response**

A JSON object with `"type": "api_key"` and an `id` such as `apikey_01BcDeFgHjKmNpQrStUvWxYz` is what Anthropic's example shows for a successful (200) call to `GET /v1/organizations/api_keys/{api_key_id}`. It represents one API key in the caller's organization, fetched with an Admin API key, and the secret is absent from it. The endpoint is Retrieve API Key, and the object it returns is named `BetaAPIKey`.